**Which plugin component to use, and what to document**

Complex tasks call for a plugin's agents, specialized knowledge calls for its skills, and hooks should be coordinated with when they are relevant. A Claude Code plugin command should also make clear which files are required, what each script is for and what the dependencies are. The plugin-dev plugin's command-development reference, in anthropics/claude-plugins-official, files the first group of advice under "Integrate with plugin components" and the second under "Document plugin structure".